**New to async APIs here. After I send a batch to Claude, what's a simple way to wait for it and then handle the answers?**

Use two small functions: one that waits and one that reads. The Claude Cookbook's Python example for the Message Batches API (October 8, 2024) has `monitor_batch` poll `client.beta.messages.batches.retrieve` until the status is `"ended"`, then hands the ID to `process_results`. In simplified form:

```python
import time

def monitor_batch(batch_id, polling_interval=5):
    while True:
        batch_update = client.beta.messages.batches.retrieve(batch_id)
        if batch_update.processing_status == "ended":
            return batch_update
        time.sleep(polling_interval)

def process_results(batch_id):
    for result in client.beta.messages.batches.results(batch_id):
        print(result.custom_id, result.result.type)

batch_status = monitor_batch(response.id)
if batch_status.processing_status == "ended":
    process_results(batch_status.id)
```

`response` is the object returned by `client.beta.messages.batches.create`, and `client` is `anthropic.Anthropic()`.